**Editing, reloading and disabling an animated backdrop**

While tuning a shader backdrop in the Desktop app's Code tab, you don't have to restart for each edit: the Claude Code mod reloads once its shader or hooks file is saved, and sending a message loads an edit that hasn't shown up after a few seconds. Switching the mod off takes two steps, relocating its folder and beginning a fresh session. All of this describes a mod stored under `~/.claude/skills/`, for example `~/.claude/skills/glow/`, which loads at session start. Its `Shader` element needs Claude Code v2.1.326 or later.